**The `budget` and other optional attachments on a Managed Agents deployment**

`budget` is one of the optional settings on a Claude Managed Agents scheduled deployment, next to files, GitHub, memory stores and vaults. It has the same shape as a session budget. The cap applies to every run separately and does not limit the deployment's cumulative spend. A deployment's `budget` also differs from a session's in that it can be cleared by setting it to `null` and later set again.